**Permissions and attribution when Claude edits maps and workflows**

Whose permissions apply when Claude creates a map or runs a workflow, and to whom is the action attributed? In both cases the answer is the user: Claude works with the permissions that person already holds, and each action is logged and can be attributed to them. The maps and workflows themselves stay governed assets of the platform. This account comes from CARTO, in its Claude marketplace listing for "The Agentic GIS Platform".